After two releases in one week, a fitness coaching app on Claude Fable 5.1 saw a slow first response each time. One release added a `rest_seconds` property to the workout plan JSON. The other left the plan format alone and gave Claude a new calendar lookup tool.

Both releases invalidated the grammar cache. Structured outputs on Claude 5.5 and earlier models compile the JSON schema into a grammar and cache it. Changing the schema's structure, as the new property did, invalidates that cache. When a request uses structured outputs together with tool use, changing its set of tools invalidates the cache as well, which accounts for the second release. Edits limited to `description` fields don't invalidate it.